**Worked example: a small team meets Anthropic's buying agent**

This example traces a hypothetical buyer through the Claude-powered buying agent that Carl Johnson, a sales development leader at Anthropic, described on September 30, 2026. The agent is built on Claude Managed Agents (beta), and its job is to take a prospect from "I want Claude for my company" to a completed purchase.

**Finding the agent.** The head of a small team opens Anthropic's Pricing page. The same chat experience is available on the Contact Sales page, inside the Claude.ai product and in Anthropic's emails.

**Choosing whom to talk to.** Anthropic intentionally kept the experience opt-in, so the buyer picks at the start between the agent and a sales rep. This buyer picks the agent.

**Describing the need.** The buyer explains what the team needs, and the agent asks a few follow-up questions. It answers the buyer's question about pricing, as it would questions about security and data.

**Receiving a recommendation.** The agent then proposes a plan and a seat count. Small teams are often pointed to the Team plan instead of Enterprise, since that is the right answer for them in some cases. Anthropic's sales team decided this is a feature, on the view that a buyer who lands on the right plan instead of being upsold is more likely to stay and have a better experience.

**Ending the conversation.** Every conversation closes in one of three ways:

- In a purchase, the buyer goes straight to checkout.
- In a hand-off, used for larger or more complex deals, the agent passes the buyer to a rep with the full conversation details.
- In a quick answer, the customer gets the information and needs nothing more.

The buyer in this example accepts the recommendation and proceeds to checkout.